# Questions and answers on file search tools in the Python Agent SDK

These answers cover `Glob`, which matches file paths, and `Grep`, which searches by regular expression. Claude calls both when it works through the Python Agent SDK.

**Where does Glob look when no directory is given?**
It searches the current working directory. `path` is optional, and `pattern`, the glob pattern, is the required input.

**What does a Glob result report?**
Matching paths come back in `filenames`. `numFiles` counts the paths actually returned, after any truncation, and `durationMs` is the time the search took in milliseconds.

**Are `-C` and `context` different Grep options?**
No. `-C` is an alias of `context`, and either sets the number of lines shown before and after a match. For one side only, `-B` covers lines before and `-A` covers lines after.

**Which Grep flags are booleans?**
Among the dash-prefixed keys, `-i` ignores case, `-n` shows line numbers, and `-o` limits output to the matched parts of each line.

```python
{"pattern": "todo", "output_mode": "content", "-i": True, "-n": True, "-A": 3}
```

**How do `numLines` and `numMatches` differ?**
`numLines` appears in `content` mode and gives the number of lines in the `content` string. `numMatches` appears in `count` mode and totals the matching lines. One exception applies: when `multiline` is True and the pattern can match a line break, it totals matches instead.

**Can an application tell that a message cut a search short?**
Yes, on Claude Code v2.1.354 or later. The outputs of both tools include the optional `stoppedByMessage`, which is True when a message sent to Claude stopped the search.